Lucía, a freelance web developer, began a framework upgrade for a client with Claude in the cloud. It has grown into weeks of follow-up tasks, and she splits her time between a laptop and an Android phone.

A Claude Code project, one coordinating conversation that runs tasks as parallel threads, suits this. Projects are in public beta on Pro, Max, Ultra, Team, and Enterprise plans. They're created and used at claude.ai/code, in the Code tab of the desktop app, or in the Claude mobile app for iOS and Android.

In the browser and the desktop app there are two ways to begin. Starting from scratch means opening the **New project** dialog and naming the stream of work. The other way brings in a cloud session that's already doing the work, which is Lucía's case, so she does it on her laptop.